Getting a team to run a process the same way across Docs, Sheets and Slides starts with saving that process once it works. The saved process is called a skill, and the team runs it consistently in all three Google apps. Saving a workflow as a skill is a feature of Anthropic's Claude for Google Workspace, an add-on in beta.